`IZoomVideoSDKDelegate`, the event interface of the Zoom Video SDK for Linux, has many pure virtual methods, and the Zoom plugin's video-sdk/linux skill warns that all of them must be implemented. The complete list runs to about 90 methods and is found in `zoom_video_sdk_delegate_interface.h`. Callbacks that an application has no use for still need an override, which the skill writes with an empty `{}` body.

```cpp
virtual void onUserManagerChanged(IZoomVideoSDKUser*) override {}
virtual void onVideoAlphaChannelStatusChanged(bool) override {}
```